Anthropic's guide "How to scale agentic coding across your engineering organization" recommends breaking complex work into sequential prompts when using a tool like Claude Code. Each command should focus on one clear objective. Its example runs in three steps: first "Create the database schema," then "implement product catalog API," and then "add shopping cart functionality." The larger job is thus delivered as an ordered series of requests instead of a single one.